**Entry matching in `builtinBrowserAllowedDomains` and `builtinBrowserBlockedDomains`**

`builtinBrowserAllowedDomains` and `builtinBrowserBlockedDomains` list the sites Claude can or can't open in the built-in browser of Claude Desktop on third-party (3P). A hostname entry matches that host and its `www.` form, and no other subdomain. An entry that begins with `*.` matches every subdomain but leaves out the bare domain. Covering a domain and all its subdomains therefore takes two entries:

```json
["wiki.example.com", "*.wiki.example.com"]
```

In `builtinBrowserAllowedDomains`, a wildcard on a public suffix, such as `*.co.uk` or `*.github.io`, is ignored, so each of those sites needs its own hostname.